**`usage.iterations` as the served-by check for refusal fallbacks**

`usage.iterations` in a Claude Messages API response reveals fallback involvement even on sticky turns, which have no `fallback` block in `content`. With the beta `fallbacks` parameter in use, as on `claude-fable-5-2`, look for an entry whose type is `fallback_message`. That entry is only half of the test: the fallback model may itself refuse, so `stop_reason` must also differ from `"refusal"`. The jq expression for the first half:

```bash
echo "$response" | jq -e '[.usage.iterations[]? | select(.type == "fallback_message")] | length > 0'
```